# Time and size limits on MCP servers in the Claude Agent SDK

An agent's use of MCP (Model Context Protocol) servers is bounded in three places: while a server connects, while a tool runs, and when a tool returns its result. A different environment variable governs each.

| Variable | Governs |
|---|---|
| `MCP_TIMEOUT` | How long a server connection may take, in milliseconds |
| `MCP_TOOL_TIMEOUT` | How long a running tool call may take |
| `MAX_MCP_OUTPUT_TOKENS` | The token limit on tool output |

**Connecting.** Stdio, HTTP, and SSE servers passed in `options.mcpServers` get 30 seconds to connect by default. Raising `MCP_TIMEOUT` gives a slow server longer to start.

**Running.** The duration of a tool call is a separate setting, changed with `MCP_TOOL_TIMEOUT`. TypeScript offers a narrower control as well: passing `timeout` to `createSdkMcpServer()` sets the tool-call limit for that one SDK MCP server, the kind that runs in-process with the application.

**Returning.** The Agent SDK enforces the same output limits as Claude Code. A successful result that has no image content and exceeds 25,000 tokens is written to a file. In its place the agent receives an error message naming the file path, which lets it read the output back in portions.

`MAX_MCP_OUTPUT_TOKENS` changes the 25,000-token figure, but a second limit counts characters. A successful text result longer than 50,000 characters is saved to a file whatever the token limit is, unless the tool declares the `anthropic/maxResultSizeChars` annotation.